**Q: I signed in to my company's organization and got "Claude Code still uses the gateway at". How do I fix it?**

That message means you're still signed in to a Claude apps gateway on a computer with no managed settings, so your Claude Code sessions stay on the gateway and your organization's Enterprise Admin Console settings don't apply. Fix it in this order:

1. Check your own Claude Code settings. If they set `forceLoginMethod` to `gateway`, remove that key and also remove `forceLoginGatewayUrl`.
2. Sign out in your terminal:

```bash
claude auth logout
```

3. Sign in to your organization again.

To check the result, run `/status` in Claude Code. A session that still follows a gateway's own settings appears there as `Cloud gateway`.